Every message to a gym's workout-logging bot is supposed to end in a database write, so the developer required the model to call a function on each turn. After he changed the model from Claude Fable 5 to Claude Fable 5.2, each request came back as a 400.

The cause is forced tool use, a `tool_choice` of `any` or `tool`, which obliges the model to make a tool call. Claude Fable 5.1 and Claude Fable 5.2 both reject it with a 400. It arrived as one of three breaking changes between Claude Fable 5 and Claude Fable 5.1, and Claude Fable 5.2 kept it, so stepping back one release to `claude-fable-5-1` does not help.

The fix is to remove both forced values from requests to these models. The bot then has to cope with a turn in which no tool call occurs.